For the Python, TypeScript, C#, Go, Java, PHP and Ruby SDKs, `error.details.error_code` is read from the error that a failed call produces. When the Claude Platform Admin API refuses a customer-owned storage request for Google Cloud Storage (Enterprise Frontier Safeguards, beta), the SDK call fails, and the error's text holds the whole response body, where you look for that field. The Rust SDK is different: its error text doesn't hold the body, so call `error_code()` on the API error instead.